**Q: Would this pass as the server certificate for a Claude Enterprise MCP tunnel? RSA 3,072-bit key, SHA-384 signature, valid through next year, issued by us.**

On those three points, yes, provided the certificate is currently within its validity period. A server certificate that you issue for an MCP tunnel in Claude Enterprise needs a signature of SHA-256 or stronger, and SHA-384 clears that. Its key can be RSA at 2,048 bits or larger, which covers 3,072. The alternative is ECDSA on the named curve P-256, P-384, or P-521.

Those aren't the only checks. The key must have no passphrase, the issuer must be a certificate authority (CA) active on the tunnel, and the key identifier and hostname rules apply as well.